**Q: My setup script creates an Admin API key in step 1 and has someone enable the Compliance API in step 2. Reviewer flagged it. Why?**

The steps are in the wrong order for reading Access Transparency events, Anthropic's records of its personnel accessing your content. Those events are delivered on the Compliance API Activity Feed, and an Admin API key created before the Compliance API was turned on can't read that feed. Swap the steps:

1. Turn on the Compliance API.
2. Create the Admin API key.
3. Read the Activity Feed with it.

If you've already run the script as written, create a new Admin API key now that the Compliance API is on. An Admin API key isn't your only choice, either: a Compliance Access Key can also read the Activity Feed.